**Q: A teammate insists thinking is permanently on for every recent Claude model, Haiku included. I'm not so sure. Who's right?**

You are. Adaptive thinking, where the model decides how much to think and the effort parameter steers it, is marked "always on" for three models in the current lineup: Claude Fable 5.2, Claude Opus 5.6 and Claude Sonnet 5.6.

Claude Haiku 5.5 is listed simply as "Adaptive", with no always-on label. The legacy Claude Sonnet 4.6 lacks that label as well. Its entry reads "Adaptive (extended deprecated)", meaning the manual `budget_tokens` mode is deprecated there. The distinction matters if you migrate from Claude Sonnet 4.6 to Claude Sonnet 5.6, since you are moving to a model on which adaptive thinking is always on.